Intercom, the customer service platform whose AI agent Fin is powered by Claude, had already seen AI elevate the role of human support teams, according to the Claude customer case study on the company. The change came from enabling those teams to focus on strategic work instead of repetitive tasks. The case study presented this as an effect Intercom had observed by then, not a forecast, and said that the transformation goes far beyond automation metrics.